When rebuilding a Messages API integration as an agent in Claude's Managed Agents, a developer who tuned reasoning with a token number needs a different lever. That number came from extended thinking (`thinking.type: "enabled"` with `budget_tokens`), a deprecated feature that Managed Agents does not make available. What takes its place is configured on the agent's model and is called effort. On Claude 4.5 models the manual thinking budget that Managed Agents applies remains fixed, while newer models think adaptively.